`The response stalled before a response was produced` ends a Claude Code turn when the response stream stalls a second time after Claude has finished thinking but before any text or tool call. On the first stall, Claude Code aborts the connection and streams the request again, at most once. That single re-stream also applies when the response headers have arrived but none of Claude's response has. Before v2.1.227, the message read `Response stalled while thinking, before producing a response`.